An insurance-quote startup's developer wants one credential of his own for testing prompts across several workspaces, plus a quick one for the default workspace. He can't find anywhere to add himself as a member of the default workspace and assumes he is locked out.

He isn't, if he holds the organization developer or admin role on Claude Platform. The default workspace has no member list, so organization developers and admins can create personal keys and legacy workspace keys there.

The same two roles can create a personal Developer API key scoped to the organization. Such a key acts as him and works in the workspaces where his role allows API use, and each Claude API request names its workspace. An organization admin can turn off key creation on the Claude Console's Security page, which would block these keys.